Input sources are the ways a request supplies content such as images and documents to Claude. Amazon Bedrock's `bedrock-runtime` endpoint leaves two of them unsupported: URL sources for images and documents, and the Files API. Code that depends on either one won't work when it calls Claude through the `InvokeModel` or `Converse` API, so that part of the code has to change before a move to this endpoint.